**What's the go get command for Anthropic SDK tracing in Go?**

*I was about to fetch `github.com/anthropics/anthropic-sdk-go` with no version suffix to try OpenTelemetry tracing. Is that the right path, and do I need anything else?*

Use the module path that includes `/v2`, at the latest version of the Anthropic Go SDK:

```bash
go get github.com/anthropics/anthropic-sdk-go/v2@latest
```

Whether you need more depends on your application. If it doesn't use the OpenTelemetry SDK yet, fetch that along with `stdouttrace`, the console exporter that prints spans:

```bash
go get go.opentelemetry.io/otel/sdk go.opentelemetry.io/otel/exporters/stdout/stdouttrace
```

A Go application that already uses the OpenTelemetry SDK skips this second command. The Anthropic SDK then emits its spans through the tracer provider that your application registers, which is the object that creates spans and passes them to your exporter.